The `delete` command in the Claude API memory tool removes a file or a directory. It needs one field besides `command`, the `path` to remove.

```json
{
  "command": "delete",
  "path": "/memories/old_file.txt"
}
```

When the path is a directory, deletion is recursive: the directory goes along with all of its contents. Your application carries out the removal, and the recommended success string for its handler is `"Successfully deleted {path}"`.